**A single S3 file copied into a Bedrock session's sandbox**

Managed Agents (beta) on Amazon Bedrock brings S3 content into a session's sandbox in two ways: a folder is mounted, or a single object is copied. For a copied object, the session reports the file's full sandbox path in `mount_path` and its S3 address in `s3_uri`, where any `{session_id}` template has been resolved. Alongside them come `id`, `region`, `description`, `instructions`, `created_at` and `updated_at`. The mounted folder has the type `s3_mount`, while the copied file has the type `s3_object` and the schema name `BetaManagedAgentsS3ObjectResource`.